Agent/Logic is a layer defined in the light-theme palette of the code-map template, which belongs to the playground skill in Anthropic's Playground plugin. The template is used for code maps, interactive HTML diagrams that draw codebase components as filled nodes. This layer groups business logic, agents and processors, and its nodes are filled with #dcfce7, listed in the palette as green-100.